`CLAUDE_CODE_SUBAGENT_EFFORT` sets the effort level at which Claude Code subagents run. It was added in Claude Code 2.1.316, released on October 31, 2026. The variable applies only when nothing else names an effort level for the subagent; in that case its value is used instead of inheriting the session's effort level.